`/code-review` is a bundled skill in Claude Code, meaning that its instructions are built into Claude Code itself. As a result, no `SKILL.md` file for it exists on disk, and there is nothing to open or edit. The review can still follow your project's conventions: add the rules that you want reviews to follow to a `REVIEW.md` file.